**Migration checklist review: swapped the model ID, reran tests. What token-related trap am I missing?**

*Leaving Claude Haiku 4.5 for Claude Fable 5.2.*

Look for any token counts you measured on Claude Haiku 4.5 and still rely on. When you move from a model before Claude Opus 4.7 to Claude Fable 5, 5.1 or 5.2, or to Claude Mythos 5, 5.1 or 5.2, those old numbers shouldn't be used to estimate costs or to judge whether a prompt fits the context window. The new models use the tokenizer introduced with Claude Opus 4.7, which counts roughly 30 percent higher, depending on the content. Add a checklist step: send your prompts to the token counting endpoint again with the `model` ID you plan to use, here `"claude-fable-5-2"`.